**Our staging key lives in a shared workspace. What's the Python for its weekly token total per service tier?**

Filter on both IDs and group by `service_tier`, using the beta Usage and Cost Analytics API on a Claude Console organization:

```python
client = anthropic.Anthropic()

rows = client.beta.organization.analytics.usage.list(
    starting_at="2026-09-01T00:00:00Z",
    ending_at="2026-09-08T00:00:00Z",
    workspace_ids=["wrkspc_01JwQvzr7rXLA5AGx3HKfFUJ"],
    api_key_ids=["apikey_01Rj2N8SVvo6BePZj99NhmiT"],
    group_by=["service_tier"],
)

for row in rows:
    print(f"{row.group.service_tier}: {row.usage.total_tokens}")
```

Swap in your own workspace and key IDs. Different filters combine with AND, so only requests that match both are counted. Since no time bucket is set, each tier gets a single row spanning all seven days. The tier's name is in `row.group.service_tier` and its count is in `row.usage.total_tokens`. The Python SDK adds the required beta and version headers itself.